Replies in an auction house's lot-description tool sometimes arrive with the beginning missing, and sometimes not at all. Two ordering rules of self-hosted Claude Managed Agents address both symptoms.

A session's event stream delivers only what happens after it opens, so the Python code opens the stream and then sends from inside it:

```python
with client.beta.sessions.events.stream(session_id) as stream:
    client.beta.sessions.events.send(
        session_id,
        events=[
            {
                "type": "user.message",
                "content": [{"type": "text", "text": "Shorten the description."}],
            },
        ],
    )
    for event in stream:
        ...
```

The second rule concerns a loop that stops reading when a turn ends. If a previous turn is still running, its end can stop the loop before the answer to the new message comes. The developer therefore waits until the session is idle before sending. Both the server's console and `ant beta:sessions connect` display the status.